**Q: Can I change a workspace's rate limits from the Anthropic Rust SDK, or only read them?**

You can do both. The resource is `client.organization().workspaces().rate_limits()`, and it has exactly two methods.

Reading goes through `list(RateLimitListParams)`, which sends `GET /v1/organizations/workspaces/{workspace_id}/rate_limits`. Awaiting it returns `Page<WorkspaceRateLimit>`.

Changing a limit goes through `update(RateLimitUpdateParams)`, which sends `POST /v1/organizations/workspaces/{workspace_id}/rate_limits/{rate_limit_id}`. That path identifies one limit by both its `workspace_id` and its `rate_limit_id`, and awaiting the call returns a `WorkspaceRateLimit`. The resource has no `create`, `retrieve` or `delete` method, so `list` is the way to read a workspace's limits.